**Q: There's a `tool_changes` field in my compaction block. What is it, and should I touch it?**

Leave it alone. On the Claude API, when an on-demand compaction request (beta `compact-2026-09-04`) also carries the `inline-tools-2026-09-15` beta header, the returned `compaction` block uses `tool_changes` to record the net effect of the tool additions and removals in the summarized messages.

Send the block back unmodified, and include the `inline-tools-2026-09-15` header on every request that contains it. The tool changes then carry over by themselves, so re-declare none of them.

Check for the field before relying on this. A block without `tool_changes` carries no tool changes at all. In that case, re-declare them in a `role: "system"` message directly after the new `user` turn of the request that adopts the block.